**Q: When can't I call a new Claude Enterprise MCP tunnel install `mcp-tunnel`, and what are the rules if I rename it?**

Reusing an existing install's name can replace the running stack, so leave that install alone. Pick a different install name in these cases:

* A tunnel stack is already running in the `mcp-tunnel` namespace.
* You deploy with Argo CD, and an Application or an earlier install's namespace already has that name. The exception is when you reuse your files after a compromise.
* You want another release name.

The new name must still contain `mcp-tunnel`, for example `mcp-tunnel-east`. For that install only, substitute it in every step and command, including as the namespace.